**Once our Claude Platform on AWS organization exists, can the old Claude API organization keep serving customers, or is it one or the other?**

Both can run at once. The new Claude Platform on AWS organization is independent of your existing one, so they can serve traffic in parallel. No hard cutover is needed: move workloads gradually, on your own schedule, until all traffic is on the new organization.

Look at rate limits before production traffic arrives. A new organization is placed on the Start tier. If that isn't enough for the load you plan to send, request higher limits in the Claude Console.